**I'm done with one of my tunnels in Anthropic's Tunnels API. Do I just send a DELETE to `/v1/tunnels/{tunnel_id}` to get rid of it?**

The Tunnels API reference lists no DELETE operation. The operation it documents for retiring a tunnel is Archive Tunnel, a POST to `/v1/tunnels/{tunnel_id}/archive`. The bare path `/v1/tunnels/{tunnel_id}` is used with GET for Get Tunnel, which retrieves that single tunnel. Replace `{tunnel_id}` with your tunnel's ID in both. The API is in research preview, so both calls need the `anthropic-beta: mcp-tunnels-2026-06-22` header and may change without a deprecation period.

```
GET  /v1/tunnels/{tunnel_id}
POST /v1/tunnels/{tunnel_id}/archive
```